Toolsets in the Claude API, namely `mcp_toolset`, computer use and browser use, share one placement rule for prompt caching: the breakpoint marker goes on the toolset entry and not on an individual member tool.

```json
"cache_control": { "type": "ephemeral" }
```

Where the breakpoint ends up depends on the toolset. With `mcp_toolset`, the API applies it to the final tool after expansion, since the developer has no control over tool order in an MCP toolset. With computer use and browser use, it lands right after the toolset's definition.